**Q: My notes say the Data Analyst plugin ships six skills in addition to its slash commands. Correct? What are they called?**

Your notes are correct. The Data Analyst plugin in Anthropic's repository anthropics/knowledge-work-plugins includes six skills:

- `sql-queries`
- `data-exploration`
- `data-visualization`
- `statistical-analysis`
- `data-validation`
- `interactive-dashboard-builder`

Skills are one of the components that plugins in this repository bundle for a specific job function, along with connectors, slash commands and sub-agents. Each of the six covers one subject area, such as SQL best practices or dashboard construction. The plugin's README lists them separately from the six slash commands, which have different names such as `/analyze` and `/validate`.